**Claude Haiku 5.5 long context prices in a cache test**

Claude Haiku 5.5 bills requests of over 100,000 prompt tokens at its long context prices. Anthropic's October 2026 Messages API test used a conversation of about 101,000 tokens with the 5-minute prompt cache, so those prices applied. The prompt side of one request cost $0.063 USD for a system prompt edit, $0.052 USD for a top-level effort change, and $0.005 USD when the conversation was read from the cache.